A freelance developer, Ilse, starts a local helper process before working with Claude Code and stops it afterward. She wrapped her launch command in a shell alias to handle this, but she forgets the alias when she returns to an earlier session, and the helper is then missing.

Two Claude Code hook events replace the alias. Hooks are handlers, such as shell commands, that Claude Code executes automatically at specific points in its lifecycle. `SessionStart` fires when a session begins and also when a session resumes, so it covers the case she keeps missing. `SessionEnd` fires when a session terminates.

Ilse registers her start script as a command hook on `SessionStart` and her cleanup script on `SessionEnd`. Because a resumed session triggers `SessionStart` too, her start script should cope with being run for a session that existed before.